**Rotate token: manual rotation for a Helm-deployed MCP tunnel**

**Rotate token** is the button on a tunnel's detail page in the Claude Console that starts token rotation for a Claude Platform MCP tunnel (research preview) deployed without programmatic access, meaning the Anthropic Helm chart runs with `setup.enabled: false`. After clicking it, write the new token into the `mcp-tunnel-token` Secret and restart the Deployment:

```bash
kubectl -n mcp-tunnel create secret generic mcp-tunnel-token \
  --from-literal=tunnel-token='eyJ...' --dry-run=client -o yaml | kubectl apply -f -
kubectl -n mcp-tunnel rollout restart deploy/mcp-tunnel
```